**Giving a whole engineering team the same effort level**

Priya administers Claude Code for forty engineers at a logistics company. She keeps posting reminders in the team chat about which effort level everyone should use, and people keep choosing their own anyway. She wants the choice made once, centrally, and held in place.

Claude Code has a managed setting for this. Managed settings are the ones that an admin sets for an organization. Version 2.1.340, released on December 8, 2026, added `lockedEffortLevel` to them, so that admins can lock the effort level for their organization. Priya puts `lockedEffortLevel` in her organization's managed settings and stops sending reminders. Because the setting arrived in 2.1.340, she also asks engineers to check their installed version:

```bash
claude --version
```